Why does `python fetch_joke.py` succeed when an earlier, separate call created that script? The application keeps one shell session alive, and its state carries from command to command. In Anthropic's example, a user asks Claude to install the requests library, write a joke-fetching script and run it. The first call is `{"command": "pip install requests"}`, the second writes the file through a `cat > fetch_joke.py << 'EOF'` heredoc, and the third is `{"command": "python fetch_joke.py"}`. This chaining of commands across tool calls is a capability of the bash tool (`bash_20250124`) on the Claude API.